**Q: If I approve one save in Common Room, will Claude go on writing contacts without asking, and guess at a missing email?**

No on both counts. The contact-research skill in the partner-built Common Room plugin tells Claude to ask before every write and to show the fields and values it is about to save, so one approval doesn't cover later writes. The skill also says, "Never invent contact details", which rules out guessing an email address or any other missing value. After a write, Claude is to report what was saved and anything that was rejected, and to give the reason for each rejection.